**`fingerprint` and `key_hash` compared**

`fingerprint` and `key_hash` come from one digest in the key set of the Access Transparency transparency log (beta, Compliance API). `fingerprint` is the full SHA-256 of the DER `SubjectPublicKeyInfo`, written as 64 lowercase hex digits. `key_hash` is its first 4 bytes, written as 8 lowercase hex digits, and serves as a selector, not an identity. Only key bytes enter the calculation, so the log's origin has no effect on it. The base signed-note format's key ID for Ed25519 keys differs here, since it depends on the name.